**Q: So I've run my test prompts and gone through all the outputs, and now I'm curious. Does skill-creator give Claude any actual philosophy for revising the skill, or is it just "fix what the user complained about"?**

It gives explicit guidance. Anthropic's skill-creator skill, part of the claude-plugins-official repository, calls improving a skill from user feedback "the heart of the loop" and sets out four principles:

1. **Generalize from the feedback**, so the skill works beyond the few test examples.
2. **Keep the prompt lean**, removing things that aren't pulling their weight.
3. **Explain the why** behind everything the skill asks the model to do.
4. **Look for repeated work across test cases**, such as similar helper scripts that the skill could bundle.

These apply after the test cases have run and the user has reviewed the results.